Reducing the risk of end-to-end enterprise transformation is the purpose given for one Claude-powered product on the Claude Marketplace. Its approach, as the vendor describes it, is a single AI platform that maps a company's entire digital estate. That product is Tessera AI, which appears among the marketplace's agents and products with the label "AI Enterprise Transformation."